AWS Web Search, a plugin in the Claude marketplace, returns results that each have four parts: a title, a URL, a publication date and an extract relevant to the query. According to the plugin's listing, results are built this way "so Claude can cite every claim." The extract is tied to what was searched for, and the remaining three parts identify the page and when it was published.